A software developer supporting a biology lab finds a handy table that pairs instrument column names with standard field names. Before building on it, she wants to know where it came from and whether it is the final word.

The table is in the field classification guide of the instrument-data-to-allotrope skill, part of the Bio-Research plugin in anthropics/knowledge-work-plugins. The guide states that its instrument-to-ASM (Allotrope Simple Model) mappings are derived from the Benchling allotropy library, hosted on GitHub as Benchling-Open-Source/allotropy. It does not present them as authoritative: for authoritative mappings, it says to consult the parser source code for the specific instrument. For the Vi-CELL BLU cell counter, the guide names its origin file, `allotropy/parsers/beckman_vi_cell_blu/vi_cell_blu_structure.py`, which is where she would check that instrument's mapping.